What a company has promised in its privacy policy is pulled into five fields by Anthropic's privacy-legal plugin: data categories collected, stated purposes, retention commitments, named third-party disclosures, and user rights such as access, delete, port and correct. Because these entries are extracted from the policy on a given date, a later change to the policy means the user should either run setup again or update the entries by hand. The fields appear under "Privacy policy commitments" in the plugin's practice profile template, in the claude-for-legal repository.